**DNS outage spiked our failure number. Has enforcement been suspended?**

*Our endpoint's hostname stopped resolving for a while and Failures per minute jumped. I assume I now have to reset the breaker.*

Check **Circuit breaker tripped** before you reset anything. On the Inference hooks settings page for Claude Enterprise, **Failures per minute** averages all webhook failures over the last 2 minutes. That total includes network and DNS errors, which never trip the circuit breaker, the safeguard that stops enforcement after sustained failures attributable to your AI security server.

An unresolved hostname is logged as `DlpWebhookTransportError`, one of the types that don't count. The rate can climb while **Circuit breaker tripped** stays empty, and a tripped breaker is something you read from that field or from **Endpoint status**, not infer from the rate.